**"SSH host key verification failed" (Claude Desktop)**

This error in an SSH remote session has two main causes. The host's key has changed, or the key is absent from the device's `~/.ssh/known_hosts` file and wasn't trusted in the app. The usual fix is to open a terminal on the device, connect to the host to check and record its current key, and retry. That method doesn't record the key when the device's OpenSSH client is used and `StrictHostKeyChecking yes` applies to the host.